Exploration, routine and critical are the three lists into which a team's recent code changes get sorted, with rationale, when it sets its risk levels. The sorting is done by a senior engineer and the control owner. Industry regulations, the scope of impact, and data on past incidents, issues, reverts and fix-forwards should ideally drive the decisions. Anthropic recommended this exercise on December 17, 2026 in "The path to an AI-native SDLC".